`org_sync_deleting_synchronized_files_started` and `org_sync_synchronized_files_deleted` are the two Claude Compliance API activity types about deleting an organization's synchronized files. The first records that the organization started deleting synchronized files. The second records that the organization's synchronized files were deleted. Both are returned by `GET /v1/compliance/activities`, as `OrgSyncDeletingSynchronizedFilesStarted` and `OrgSyncSynchronizedFilesDeleted` objects.